**I reran a borderline configuration and it's still basically sitting on the quality bar. Every row in my Claude API latency report has to say pass or fail, right?**

No, there is a third outcome: undecided. In a measured latency search (many latency changes weighed on an eval), noise is the gap between two side-by-side runs of the unchanged setup. A configuration whose quality point estimate lies within that noise of the bar is neither accepted nor rejected at first; it gets another pass. You have done that. Since the estimate is still inside the noise, report the configuration as undecided. The rule cuts both ways, so it applies whether the estimate sits slightly above the bar or slightly below it.